**I thought prompt caching on the Claude API meant picking out a block myself and marking it. Is there a less fiddly option?**

There is, and it is called automatic caching. It is the simplest way to use prompt caching, the feature that makes repeated context cheaper on later requests. You don't choose a block. You pass `cache_control: { type: "ephemeral" }` as a top-level parameter of `client.messages.create` in the TypeScript SDK, at the same level as `model` and `messages`, and the API caches the last cacheable block.

```typescript
const response = await client.messages.create({
  model: "claude-opus-5-6",
  max_tokens: 16000,
  cache_control: { type: "ephemeral" }, // top level
  system: referenceText,
  messages: [{ role: "user", content: "List the main topics" }],
});
```